Calling `client.beta.dreams.archive(dream.id)` from the Python SDK on a dream in a terminal state (`completed`, `failed` or `canceled`) sets `archived_at` and leaves `status` unchanged. A dream is the research-preview Claude Managed Agents job that curates a memory store from past sessions. After the call, default list responses exclude the dream, though it stays readable by ID. A second archive call on the same dream is an idempotent no-op, and there is no unarchive.

```python
client.beta.dreams.archive(dream.id)
```